D&B Finance Analytics is a listing in the Claude marketplace with the tagline "Commercial credit decisioning and portfolio risk workflows for AI." The listing says it enables AI-powered credit decisioning, portfolio monitoring and risk management workflows that draw on D&B data and analytics. One condition applies: using it requires a D&B Finance Analytics license. Inquiries go to anthropicleads@dnb.com.